**From Ticket Labels to Legal Briefs: How Output Shape Sets the Grader for a Claude App**

An eval runs a Claude application on a set of inputs, and a grader turns each output into a score. Picture three features ordered from most to least constrained.

At one end, Claude routes a support ticket to `billing`, `shipping` or `returns`. The output space is closed, so a programmatic check fits: code compares the label with the expected one. Exact match, substring containment, JSON schema validation, successful compilation and a passing test belong to the same family. These checks are free and deterministic, and they measure the answer itself. Applied to prose that could be worded many valid ways, they turn brittle and start measuring phrasing.

In the middle, Claude explains an error message to a customer. No single explanation is correct, yet good ones share recognizable qualities. A model-graded pointwise rubric handles this case: a second Claude call receives the input, one output and the rubric, then returns a score with a short explanation. Summaries and drafted emails are graded the same way. The rubric should consist of claims that the judge can verify, such as "the response does not fabricate API parameters", and not a scale like "rate helpfulness 1-5".

At the far end, Claude drafts a legal brief and the question is whether its reasoning is sound. Even the rubric is hard to write here. A handful of briefs graded by a person may then be worth more than a hundred graded by a model. The price is frequency, because an eval built on a small, curated, hand-graded subset cannot run as often.